**Message accumulator and SSE exception type in Java**

Accumulating a message with a built-in helper became an option for Java developers on March 25, 2025. An exception type for server-sent events (SSE) appeared on the same date, as did convenience methods covering some, though not all, response headers. These three client features were part of version 0.9.0 of the Anthropic Java SDK (anthropic-sdk-java).